Lacuna Research, a literature search connector on the Claude marketplace, states the size of its coverage in four figures. According to its listing, it searches over 2.3 million papers and preprints, 215,000 authors, 6,200 venues and 28,000 research directions. The listing says this material spans deep learning, computer science and AI.